`## Enforcement posture` is the heading in an ip-legal practice profile where escalation routing is stored. The cold-start-interview skill, part of the ip-legal plugin in Anthropic's claude-for-legal repository, tells Claude to ask how people escalate today (Slack, email, a ticket, a standing meeting) and what turnaround is realistic (same day, 24 hours, end of week). Claude is to record the answers under that heading rather than create a separate section for them. Skills that produce clearance, freedom-to-operate (FTO) or open source (OSS) findings then use this routing.